**No web tools, yet still exposed to web text**

An agent without `web_fetch` or `web_search` can still end up reading words from a webpage. In a Claude Managed Agents (beta) multiagent session, a fetcher agent assembles its results from untrusted pages and sends them to the lead agent, which may include that text in the next task it assigns. The recipient can run commands, write files and change records, so its tools belong on the `auto` or `always_ask` permission policy; `always_ask` has a person approve each call. That recipient is the writer, the third agent in the split between reading and acting.